**Q: WinGet package for Claude Code? And does it keep itself current?**

The package ID is `Anthropic.ClaudeCode`. Install it on Windows with:

```powershell
winget install Anthropic.ClaudeCode
```

It does not keep itself current, because WinGet installations of Claude Code have no auto-update. To pick up the latest features and security fixes, run the upgrade periodically:

```powershell
winget upgrade Anthropic.ClaudeCode
```

If a manual upgrade step doesn't suit you, the native install is the recommended alternative. Native installations of Claude Code update automatically in the background, whereas a WinGet copy stays on its version until you upgrade it.